On-demand compaction's two silent failure modes both concern the `compaction` block, the signed summary returned by this Claude API beta (`compact-2026-09-04`). Omit the block from a later request and Claude has no summary. Keep summarized messages behind the block and the API delivers them to Claude a second time. Neither mistake necessarily raises an error. Models with preserved thinking pay more. An omitted block invalidates thinking since the swap, plus earlier thinking unless the full history is resent. Leftover summarized messages invalidate the thinking inside them and after them.